**Q: I'm new to embedding Zoom meetings in a web app. What is a "tracking ID" for?**

A tracking ID is a value your application supplies when a user joins a Zoom meeting, so that you can identify that user across sessions. The Meeting SDK Web reference in the partner-built Zoom plugin, part of Anthropic's knowledge-work-plugins GitHub repository, describes its purpose this way: tracking IDs allow you to identify users joining meetings from your application, for analytics and tracking purposes. In code, it is the `trackingId` field passed in the join call. If the same person joins one meeting on Monday and another on Thursday through your app, and both joins carry the same ID, you can tell that the two sessions belong to one user.